An image content block carries a picture to Claude as part of the message content. The image inside it is base64-encoded, and four formats are supported: JPEG, PNG, GIF and WebP. These requirements were stated in the Claude documentation used as the knowledge base for the Claude Cookbook guide "Retrieval augmented generation", published July 2, 2024. The guide's recorded evaluation treated encoding, format and placement in the message content as the three key points on the topic.